**Scope and life cycle of a Claude Console invitation**

An invitation sent from the Members page of the Claude Console (platform.claude.com/settings/members) concerns the Console organization as a whole. That scope matters when deciding where to start. Someone adding a person to the overall organization uses the Members page procedure, while someone working inside one particular Console Workspace should follow the separate Workspace instructions, found in the Claude Help Center under "Create and manage Workspaces in the Claude Console."

The question of who may act has a short answer. Only Admins of the organization are able to manage Console members and invitations, which covers both sending an invitation and revoking one.

The life of an invitation begins when the Admin prepares it. Along with the email addresses, the Admin specifies a role, chosen from a drop-down, and does so ahead of clicking "Send Invites." New users therefore have their role selected for them as part of being invited.

Once sent, the invitation is visible on both sides. The invitee receives it as an email, and the Admin sees the invitee on the Members list carrying a "Pending" badge.

The pending period has a time limit. A newly invited member is given three weeks to accept the invitation via email, and the invitation expires if that time passes without acceptance.